**Q: Won't exposing our CI/CD pipelines as MCP tasks force us to redo our alerts and dashboards?**

Not under the design of SEP-1686, the Model Context Protocol Tasks proposal created 2025-10-20. It stated that existing monitoring, alerting and observability tools continue to work unchanged, because execution happens almost entirely within the existing workflow-management system.

The MCP server is a thin wrapper that maps the system's APIs to tasks, which are requests wrapped for polling and deferred result retrieval. The pipeline keeps its own execution state, logs and results. SEP-1686 is preserved as a historical record of the experimental tasks feature in the `2025-11-25` specification, and the draft specification moves tasks out of the core protocol into the `io.modelcontextprotocol/tasks` extension (SEP-2663).